PowerShell commands in Claude Code can inherit variables that hooks persisted, starting with v2.1.296. Claude Code extracts the assignments from the `CLAUDE_ENV_FILE` file and copies them over, with no execution of the file by PowerShell. Three limits apply. First, all content must be blank lines, `#` comments, or plain assignments, counting every hook's writes in the session and any script assigned to the variable before launch. Second, sandboxed PowerShell commands get nothing. Third, Windows omits any variable with `/` or `\` in its value, since path notation differs between Git Bash and Windows.